**Our Java service builds every Claude request from one template. What has to come off when the request is a compaction?**

For on-demand compaction (Claude API beta, header `compact-2026-09-04`), which returns a conversation summary in place of a reply, drop four settings:

| API name | Java, PHP | C#, Go |
|---|---|---|
| `context_management` | `contextManagement` | `ContextManagement` |
| `stop_sequences` | `stopSequences` | `StopSequences` |
| `output_config.format` | `outputConfig.format` | `OutputConfig.Format` |
| `tool_choice` of type `any` or `tool` | `toolChoice` | `ToolChoice` |

Ruby spells the format setting `output_config.format_`. Context management can't be combined with on-demand compaction on one request. The API rejects the other three, since they would do nothing on a summarization call. Keep the system prompt and tools from your template, because those should match the rest of the conversation.